"Is thirty seconds enough?" A developer at a dog-walking app has put a short pause in her rollback script so that agents don't lose their notes about each pet. For self-hosted Claude Managed Agents on Docker Compose, thirty seconds falls short of the default.

Idle sandboxes need time to save their memory store files, and the wait has a formula: take `CMA_SANDBOX_MAX_IDLE` from the `.env` of the new release, the one being rolled back from, and add 1 minute. With default settings, that comes to 2 minutes. If her team changed the setting, the wait changes with it.

The pause belongs ahead of the shutdown commands, which run in the new Compose directory only once it's over:

```bash
docker compose stop sandbox
docker compose down
```